**Incident Review (Illustrative): A Document Classifier's First Day on Claude Haiku 5.5**

This fictional review follows a team that moved a document classifier on the Claude API from Claude Haiku 4.5 to Claude Haiku 5.5.

**Event 1: every request failed with a 400.** The code sent a sampling parameter and began the assistant's reply with prefilled text. Claude Haiku 5.5 returns a 400 for an assistant prefill, for `budget_tokens` and for non-default sampling parameters. Removing the prefill and resetting the sampling parameter to its default did not end the errors, because the service used API version `2026-10-21`, on which Claude Haiku 5.5 rejects any sampling value. Deleting the parameter did.

**Event 2: spending exceeded the forecast.** The team had capped prompts at a size it knew as 90K tokens. Claude Haiku 5.5 has a newer tokenizer that counts the same text as about 30% more tokens, so the largest prompts measured roughly 117K. They fit easily in the model's 1M-token context window (max output is 128K), but they crossed a pricing line. Claude Haiku 5.5 costs $0.10 input / $0.50 output per MTok (million tokens) for prompts of 100K tokens or fewer. Above 100K the rates are $0.50 / $2.50, five times as much.

**Event 3: some documents received no label.** Those responses carried `stop_reason: "refusal"`, which the safety classifiers of Claude Haiku 5.5 can return. The team had expected the platform to recover automatically, but this model has no server-side fallback.

**Actions.** Strip sampling parameters, recompute the prompt cap against the 100K threshold using new token counts, and add a code branch for refusals.